For editing videos with Claude, and for building motion effects, hooks and captions, the Claude marketplace lists a connector from HeyGen. That connector is called HyperFrames by HeyGen. The listing states that "Claude now can edit your video with HyperFrames," and the marketplace page carries an "Add to Claude" link for adding the connector.